**Q: Replying to every applicant is just good manners, right? Seems like a lot of work for a small shop.**

The hiring-screener skill in Anthropic's Small Business plugin disagrees on both counts. It treats a reply to every applicant as "reputation management, not courtesy" for a small business. A candidate who never heard back tells people about it, and in a trade in a mid-size town, that story reaches the exact person the owner wants to hire next year.

On the workload, the skill calls replying cheap. Three drafted messages cover the entire field of applicants: an invite to interview, a hold for strong candidates who are not first in line, and a decline.